Preparing a job so that Cowork can complete it by itself raises three practical questions. Which files should it be given? How should the deliverable be described? How should its work be checked? Anthropic, which presents Cowork as Claude you can hand off work to, covers all three in its on-demand webinar named "Cowork for Nonprofits."